Last week the translation agency's glossary server moved from plain HTTP to TLS. The developer who keeps it reachable from Claude changed one word in the config and considered the job finished. With a Claude Enterprise MCP tunnel, there is a second part.

A route maps a name to an MCP server's internal URL in `values.yaml`:

```yaml
gateway:
  config:
    routes:
      glossary: https://glossary-mcp.example.corp:8443
```

Once that URL begins with `https://`, the proxy settings of the tunnel stack must also include one of two things: `include_system_cas`, or a mounted `ca_file`. CA stands for certificate authority, and either option meets the requirement. The proxy in question is the stack's own `mcp-proxy`, which the Helm chart calls `gateway`. Other route rules are unchanged by the switch: the URL keeps the `scheme://host:port` form and carries no path.